**Q: I research individual companies. Am I correct that the FMP plugin lets me read earnings transcripts and follow congressional trades from Claude?**

Yes, both are among the uses that FMP's listing in the Claude marketplace names. With this financial market data plugin, users can look up company fundamentals, pull financial statements, screen stocks, read earnings transcripts, and track insider and congressional trades. The listing adds "and more" after these five activities. Some of them have similarly named entries in the plugin's tool list: `company`, `earningsTranscript` and `insiderTrades` all appear there. For company research, the plugin's coverage also extends to SEC filings.